**Questions and answers on managing Claude Code at scale**

The answers below report Anthropic's positions as of its May 14, 2026 article, "How Claude Code works in large codebases."

*What is an agent manager?*

It is a role that Anthropic describes as emerging in several organizations. The agent manager combines PM and engineer work in one hybrid function, and that function is dedicated to managing the Claude Code ecosystem.

*Which governance questions should a large organization expect?*

Anthropic notes that such questions arise early, particularly in regulated industries, and it gives three examples. One concerns control: who decides which skills (packaged instructions for specific task types) and plugins (bundles of skills, hooks and MCP configurations) are available? Another concerns duplicated effort, since thousands of engineers might independently rebuild the same thing. The third concerns review, namely how to ensure that AI-generated code goes through the same review process as code written by humans.

*How widely have Anthropic's deployment patterns been tried?*

Anthropic says that the patterns it describes for large codebases have worked across many of its customers. It adds a condition: the guidance assumes a conventional setup.

*Do the patterns settle every case?*

They do not. In Anthropic's words, "Any remaining complexity requires judgment specific to your codebase, tooling, and organization."

*Who at Anthropic helps with those specifics?*

The Applied AI team does. It works directly with engineering teams to translate the general patterns into the specific requirements of their organization.